**Leaving out a cache write rate in Claude Code pricing**

A per-model pricing row in Claude Code has to be complete, with `input`, `output`, `cacheRead`, and two cache write rates, `cacheWrite5m` and `cacheWrite1h`. You can omit either cache write rate only when an older field is present to cover the gap, because Claude Code uses that field's value for any cache write rate left unset. The older field is `cacheWrite`, placed in the model's row under `overrides` in the managed `modelPricing` setting. Keep it in the row for machines running a version earlier than v2.1.334, where it is mandatory.